**Per-case scores across hillclimb rounds, in one file?**

*Want to see which eval cases moved between rounds without joining every `results.jsonl` myself.*

That view exists as `trajectory/scores.tsv` inside the `.claude/hillclimb/<flow>/` working directory that `/claude-api hillclimb` uses while improving a Claude-powered app. It holds the per-case mean of the primary metric, with one column per round. The file is derived by the report builder, either the full or the lite one, so it isn't something you or your runner write. Because it covers the primary metric as a mean, go back to each round's `results.jsonl` for other metrics or for individual reps (repeat runs of a case).